# Comparison: `receipts` and `session-report`

Two Claude Code plugins, `receipts` and `session-report`, read the same session transcripts and use them to answer different questions.

| | `session-report` | `receipts` |
|---|---|---|
| Question | Where am I wasting tokens? | Was this worth it? |
| Looks at | Cache hit rates, expensive prompts | What shipped, in which projects, against what spend |
| Hands you | A list of optimizations | A personal impact report |
| Reason to install | To make usage cheaper | To explain why the usage was worth paying for |

Receipts, part of Anthropic's `claude-plugins-official` marketplace, is built for a particular moment: someone asks what all this Claude Code usage is actually buying. Its report answers from the user's own session history, the files matching `~/.claude/projects/**/*.jsonl` that already sit on disk. It reads them locally with file I/O and read-only `git`, and it makes no network calls.

Although `receipts` sets work against spend, a reader will find no dollar amounts in its report, no "hours saved" figure, and no split of spend by activity. The omission is deliberate. In the README's account, any of those would be a guess presented as a measurement, and a single bad number would discredit the rest of the page. The remaining content is intended to hold up when someone challenges it.